Graph, the LaunchNotes product for engineering teams that runs on Claude in Amazon Bedrock, generates customized release notes and technical docs in seconds, according to Anthropic's LaunchNotes case study. The release notes are described as tailored and up to date. The case study also says that Graph provides shared context for team meetings without manual preparation.